**Writing the confirmation dialog for a "Remove from Claude Tag" button**

An admin console built on the Claude Tag API (beta, Claude Enterprise organizations only) needs a dialog in front of Remove Slack Channel, the endpoint that takes a channel's `slch_` ID and deletes Claude Tag's data for it. A first draft read: "Delete this channel? Claude will no longer respond." Both sentences are wrong, and the revision replaces them line by line.

*"This deletes the channel's Claude Tag settings, sessions and memory. Your Slack channel and messages are not deleted, archived or changed."* The draft suggested that the Slack channel would vanish. The operation matches the removal an organization owner makes in claude.ai and leaves Slack untouched.

*"Claude may answer here again."* After removal the channel falls back to an inherited on/off value, such as its Slack workspace's. If that value is on, Claude responds to the next mention. The dialog should offer a second button, "Turn Claude off instead", which changes the channel's settings and is the right action for someone who wants Claude kept out.

*"Some configuration that will be deleted is not shown here. Review the channel in claude.ai first."* A console fed by the API cannot display the channel's own lists of plugins, skills and channel managers, because the API does not show them. Removal erases them anyway.

*"This cannot be undone."* The statement belongs directly above the confirm button, next to a reminder to export any transcripts that must be kept.